**When a subagent's report mentions permission settings**

If a Claude Code subagent writes `--dangerously-skip-permissions` or `bypassPermissions` in its final report, those words reach Claude unaltered, but the report gains an extra first line. The same extra line appears when a report mimics a tag such as `<system-reminder>`. You can recognize it by its opening text, `[harness: subagent output matched instruction-shaped pattern(s):`. This is the marker line, added by the subagent output scan that Claude Code applies to every report before Claude reads it.